**Q: Which address does Claude's quickstart MCP server use? And if the port is busy, Express just throws, right?**

The JavaScript server is one file, `server.mjs`. It listens on `127.0.0.1` at the port in the `PORT` environment variable, defaulting to 3000. On the default port it prints `quickstart-server listening on http://localhost:3000/mcp` once it is up.

Express 5 doesn't throw for a taken port. It reports the problem through the `listen` callback's `err` argument, so the callback checks `err`, prints the reason and exits. Here `app` is the Express app from the MCP TypeScript SDK's `createMcpExpressApp()`:

```js
const PORT = Number(process.env.PORT ?? 3000);
app.listen(PORT, '127.0.0.1', (err) => {
  if (err) { console.error(`failed to listen on ${PORT}: ${err.message}`); process.exit(1); }
  console.log(`quickstart-server listening on http://localhost:${PORT}/mcp`);
});
```